**Tool search headers and fields in Claude Desktop on 3P**

The tool search headers and fields are parts of a request that an LLM gateway must accept when it serves Claude Desktop on 3P (third-party). They affect MCP tool search. The status code of a refusal changes how far the damage spreads: if the gateway refuses these headers and fields with a status other than 400 or 422, the problem is no longer confined to MCP tool search, and every message is affected.